An engineer adapting an advisor workflow for her firm wants to know what happens if a helper task fails midway through matching accounts to an estate plan. Step 5, "Compare", of the estate-and-tax-brief skill in Anthropic's Claude for Financial Advisors plugin dispatches that matching to a subagent, a separate helper agent:

`Agent(claude-for-financial-advisors:titling-compare)`

The call runs in the foreground, with `run_in_background: false`, so that what it returns arrives as the call's result inside the same turn. Three situations trigger a fallback: the dispatch errors, it is refused because the concurrent-subagent limit is reached, or it hasn't come back by the time the turn would otherwise end. In any of them the skill tells Claude to run the comparison by hand, and never to end the turn with it outstanding.